A nonprofit's development director, Amara, has years of donor letters and annual reports that read well, yet no document explains how the organization writes. A board member has asked for one, and she would rather build it from the existing material than from a blank page.

The Brand Voice plugin in the Claude marketplace has a skill for this, called `guideline-generation`. It generates, creates or builds brand voice guidelines from source materials. According to its description, the skill should be used when the user asks to "generate brand guidelines", "create a style guide" or "extract brand voice". Amara's letters and reports would be the source materials, and "create a style guide" is the listed request that matches her goal. Applying guidelines to new writing is the job of a different Brand Voice skill, `brand-voice-enforcement`.